**`zTscoder.exe` and shutdown order**

`zTscoder.exe` is the encoder that Zoom uses on Windows to convert a Meeting SDK local recording to MP4 after `StopRecording()`. An app must wait for it to finish. The integration example in the partner-built Zoom plugin (Anthropic's knowledge-work-plugins repository) checks once per second with `Sleep(1000)`, processes the recording file when the process is gone, and cleans up the SDK only afterward. In the code, `encoderProcess` is `L"zTscoder.exe"`.

```cpp
while (encoderHasStarted && !encoderFinished) {
    if (!IsProcessRunning(encoderProcess)) {
        encoderFinished = true;
        processRecordingFile();
    }
    Sleep(1000);  // Check every second
}

if (meetingService) DestroyMeetingService(meetingService);
if (authService) DestroyAuthService(authService);
CleanUPSDK();
```